**Comparison sheet: where Claude reads PDFs, by API and source type**

This table lists PDF support on the Claude API and on the AWS and Google Cloud offerings. Every "Available" entry covers all models. "Base64 only" means the PDF must be encoded into the request itself.

| Platform | Messages API | Managed Agents |
| --- | --- | --- |
| Claude API | Available | Available |
| Claude Platform on AWS | Available | Available |
| Amazon Bedrock | Available, base64 only | Available, base64 only |
| Amazon Bedrock (bedrock-runtime) | Available, base64 only | Not listed |
| Claude Models on Google Cloud (Anthropic managed) | Available | Available |
| Claude Models on Google Cloud (Google managed) | Available, base64 only | Not listed |

Reading down the Managed Agents column gives four platforms, and Amazon Bedrock is the one among them with a source restriction.

The AWS rows differ in two steps. Going from Claude Platform on AWS to Amazon Bedrock keeps both APIs and adds the base64 limit. Going on to Amazon Bedrock (bedrock-runtime) keeps that limit and leaves the Messages API as the listed route.

On Google Cloud, both differences arrive together. The Anthropic managed offering has two APIs for PDFs, whereas the Google managed offering has the Messages API and accepts base64 sources only.

Platform rules are not the sole reason to send a PDF inline. A developer who needs HIPAA-eligible PDF processing should embed the document in the Messages API request (endpoint `/v1/messages`) and not upload it with the Files API for reference by `file_id`, because PDFs sent through the Files API fall outside HIPAA eligibility.